A QA engineer has heard that Claude Code fixes many rejected requests by itself, so he is surprised when a `400` naming `strict` lands in his terminal. The logs of the company's LLM gateway, the proxy to the model provider, show the request was even sent a second time first.

Claude Code has no recovery for this rejection. When the upstream rejects a beta tool field other than `defer_loading`, such as `strict`, the `400` reaches the developer. Before it does, the gateway can see the request again without the tool search fields, which accounts for the second log entry. To stop Claude Code from sending such fields, he sets:

```bash
export CLAUDE_CODE_DISABLE_EXPERIMENTAL_BETAS=1
```

If the gateway is passing the tool schema field while stripping its paired beta header, the operator can instead forward both together.